**Glossary: groups, limiter types and IDs in the Claude Rate Limits API**

**Rate Limits API.** A part of the Admin API that reads an organization's rate limits and reads, sets and clears the limits of its workspaces. Setting workspace limits is not available on Claude Platform on AWS.

**Rate limit group.** The unit that limits attach to and that a workspace update changes. A group can hold more models than its `display_name` suggests. An entry named Claude Opus 5.5 with `"models": ["claude-opus-5-5", "claude-opus-5-6"]` also covers Claude Opus 5.6, so an update to that group reaches both.

**Limiter type.** One kind of limit within a group, such as `requests_per_minute` or `output_tokens_per_minute`.

**Override.** A value stored on a workspace for one limiter type. Without one, the workspace inherits the organization's value.

**Inherited listing.** The workspace list response produced by `include_inherited=true`. An entry in it never repeats a limiter type. It contains each type for which the organization has a value on that group, along with any type the workspace overrides. The number shown is the override when one is stored and the organization's number otherwise.

**`rate_limit_id`.** The identifier that tells an update which group to change, for example `rlt_01NwFawrTvAijwqn8AjKVBPS`. It appears as `id` on entries from the organization endpoint and as `rate_limit_id` on entries from the workspace list endpoint. For a group that has no override yet, the inherited listing supplies it, because that listing returns the groups open to being set.

**Scope of an ID.** Rate limit IDs differ among organizations. A tool that manages several of them looks up each group's ID separately in every organization, and does not carry one over.